**The Zapier build path in order**

The file `small-business/skills/build-connector/reference/use-zapier.md`, in Anthropic's repository anthropics/knowledge-work-plugins, belongs to the small-business plugin's build-connector skill. It applies when discovery has turned up no native Claude connector, and it takes Claude through the Zapier MCP server in this sequence.

**First, authentication.** The owner connects the Zapier platform in a browser, if it isn't connected already.

**Second, the existence check.** A call to `discover_zapier_actions` with the exact product name reports the category and the totals of read, write and search actions. An empty result means the app isn't on Zapier, and the skill continues with `discovery.md`, section 3. The call also supplies `selected_api`, the app identifier that later calls depend on. It is copied verbatim and never constructed; Zapier's example is Gmail, whose value is `GoogleMailV2CLIAPI` and not the plausible `GmailCLIAPI`.

**Third, the app's account.** The owner connects the specific tool on Zapier's page.

**Fourth, enabling and trimming.** `enable_zapier_action` receives the `selected_api`, the specific action chosen from the scope, and `app_display_name`, which makes confirmations show a name like "Gmail" and never a raw API ID. Every enable call is followed by `inspect_zapier_actions`, which reads back what is actually on, and by `disable_zapier_action` for anything the scope didn't name. The action list that ships has to match the approved scope exactly.

**Fifth, testing.** The connection is tested against the owner's actual use case.

The file also covers the task bill, an estimate of which goes in front of the owner before any build.